**45 MB marketplace ZIP rejected during validation**

*Plugin uploads allow 200 MB, so I expected validation to take this easily.*

Validation has a smaller cap. The Claude Enterprise Plugins API's `validate_archive` endpoint, which checks a zipped marketplace directory, returns `413` when the `archive` part or the request's declared body length exceeds 32 MB. Trim the archive, or validate by URL with `validate_repository`, which reads public GitHub repositories.

The request shape is strict as well. Send `multipart/form-data` with one `archive` file part that has a file name and no other form field, or the response is `400`. With the Python SDK:

```python
import anthropic

client = anthropic.Anthropic()
with open("marketplace.zip", "rb") as archive:
    report = client.organization.plugin_marketplaces.validate_archive(archive=archive)
```